Someone at Beatriz's company deleted the #ops Slack channel and created a new one with the same name. Since then her OAuth 2.0 server has refused Claude's token requests from that channel, though her list of allowed callers is untouched.

The cause is how Claude Tag names agents. An agent is Claude's identity in one Slack channel, and every identity token's `sub` claim starts with the organization's subject prefix and ends with one agent's ID:

```text
wimse://identity.anthropic.com/org/<your organization ID>/agent/
```

Agent IDs change, for example when a Slack channel is deleted and recreated, so the new #ops has a subject that her list doesn't contain.

Beatriz can copy the channel's full subject from its **Advanced** tab, check that it starts with her organization's prefix, and update the list. Her authorization server connection then receives tokens whose `sub` matches an allowed entry.